Athena Intelligence, a startup pairing an AI-native workspace with an autonomous agent built on Claude, counts a leading global professional services firm among its customers. Anthropic's case study on Athena reports that the firm went to production across multiple practice areas in eight weeks. A technology lead at the firm said, "Athena's not a tool anymore."